A follow-up session in the Claude Cookbook context engineering tutorial (March 20, 2026) either inherited earlier notes or started from nothing, depending on which handler object it received. The Python notebook produced the empty case like this, with `S2_TASK` as the follow-up prompt and `run_research_session` as its own helper:

```python
empty_memory = MemoryToolHandler()  # fresh, empty /memories
memory_s2_without = run_research_session(
    S2_TASK, memory_handler=empty_memory, max_turns=12,
    label="memory/s2-without",
)
```

That agent found nothing saved and had to go back to the review documents. Inheriting notes required `memory_handler=memory`, where `memory` was the very `MemoryToolHandler` instance used by the first session.